**What exactly is the Timebase Atlas plugin on the Claude marketplace? Is it some kind of database?**

Timebase Atlas is a plugin listed on the Claude marketplace at claude.com/marketplace/plugins/timebase-atlas. Its listing calls Timebase Atlas "the knowledge model for industrial data" and describes it as a knowledge graph. According to that listing, the graph takes tags, rows and topics from across a plant and turns them into a model that both people and agents can reason over. The description centers on modeling: plant data goes in, and what comes out is a knowledge model meant for human users and agents alike.